# Troubleshooting: "Retrieve API Key Did Not Return My Full Key"

**Symptom.** A developer calls the Claude Admin API's Retrieve API Key endpoint, `GET /v1/organizations/api_keys/{api_key_id}`, with an Admin API key and expects to copy the key's secret from the response. The only key-like text that comes back is truncated:

```json
{
  "partial_key_hint": "sk-ant-api03-R2D...igAA",
  "scope": {
    "type": "workspace",
    "workspace_id": "wrkspc_01AbCdEfGhJkLmNpQrStUvWx"
  }
}
```

**Cause.** Nothing has failed. Retrieve API Key never returns a key's secret value, so it cannot be used to recover one. The `partial_key_hint` field in the example response shows a few characters from the start and end of the key with an ellipsis between them, and it is not the complete secret.

**Fix.** If the goal is to view your own API keys or create one, go to the API keys page in the Claude Console. The Admin API endpoint serves a different purpose, which is programmatic key management: code looks up one key in the organization by its ID and reads information about it.

**What the response is still useful for.** The call describes the key even though it withholds the secret. For example, an administrator who wants to know which workspace a key is tied to can read the `scope` object. In the excerpt above, `scope` has a `type` of `"workspace"` and a `workspace_id` with the prefix `wrkspc_`, which identifies the workspace in question.